`environment_id` is a Claude Tag setting, shown as a read-only String under `items.settings` in the Anthropic Terraform provider's `anthropic_beta_claude_tag_slack_workspaces` data source. It accepts two kinds of identifier. One starts with `env_` and names the environment in which Claude's sessions run. The other starts with `ccpool_` and identifies a self-hosted runner pool. When several settings levels could supply it, the nearest level that sets it decides.